Somebody's smart-office side project books rooms through Claude, and the one place that executes an action assumes it is always a booking. They would like a tidy spot to decide which Python function runs, plus a sane outcome when the name is unfamiliar.

A hand-written agent on the Claude Messages API uses a dispatcher for that. Each `tool_use` block in a response carries the tool's `name` and its structured `input`. The dispatcher branches on the first, reads arguments from the second, and returns an error dict when nothing matches:

```python
def run_tool(name, tool_input):
    if name == "create_calendar_event":
        return {
            "event_id": "evt_123",
            "status": "created",
            "title": tool_input["title"],
        }
    return {"error": f"Unknown tool: {name}"}
```

The loop calls it as `run_tool(tool_use.name, tool_use.input)`. The booking result above is hardcoded, and a real system would call its calendar API there.